While drafting a runbook for connecting customer storage, a developer at a museum audio-guide company writes "create a fresh workspace" as a mandatory step and wonders whether it always applies. The company generates tour scripts with Claude and offers Enterprise Frontier Safeguards (EFS) to museums. EFS is an Anthropic program that is turned on in a workspace and that involves a storage bucket held by the platform or by the customer.

A platform handling customer bucket setup for EFS can reuse a linked workspace, so the runbook should include that option. The same setup work also covers finding buckets and reviewing the setup files.

One warning belongs beside this step. Anthropic can withdraw a customer's approval and then refuse that customer's requests in a workspace with EFS on, so the company should read `programs.efs` on each museum's user profile on a schedule.